A consultant keeps a second workstation where he wants Claude Code to run with only the plugins he installs by hand. Every launch brings in the ones enabled on his claude.ai account, and disabling them one after another is tedious.

Claude Code has a single switch for this, `syncClaudeAiPlugins`. Setting it to `false` turns off all claude.ai-synced plugins in that machine's terminal sessions. He adds it to his user settings, `~/.claude/settings.json`:

```json
{
  "syncClaudeAiPlugins": false
}
```

An organization can set the same key in managed settings, the policy that administrators control.

Once it is `false`, Claude Code stops downloading plugins from claude.ai. At the following start, it moves those it had already synced into `~/.claude/plugins/.trash/` and doesn't load them any more.